**Q:** New to Go here. My code says `if res.Age == 0 { /* not provided */ }` on an Anthropic Go SDK response. A reviewer flagged it but didn't say why. What's wrong?

**A:** A zero can mean two things: the response really contained `0`, or no usable value arrived and Go's zero value is sitting there. Response fields in the Anthropic Go SDK are plain values, so comparing against `0` or `""` can't separate those cases. Ask the metadata in the struct's `JSON` field instead. Its `.Valid()` method is true only when three things hold: the property was present, it wasn't `null`, and it unmarshaled successfully.

```go
// Animal is an example response struct
raw := `{"owners": 1, "name": null}`
var res Animal
json.Unmarshal([]byte(raw), &res)

res.JSON.Owners.Valid() // true
res.JSON.Name.Valid()   // false, res.Name is ""
res.JSON.Age.Valid()    // false, res.Age is 0
```

Whenever `.Valid()` is false, the field holds its zero value.